A per-step token breakdown is available for any Claude Messages API request sent with the `compact-2026-01-12` beta, which lets the API summarize older context at a token threshold. Every sampling pass gets its own record of input and output tokens, labeled by `type` (for example `"message"` or `"compaction"`). Client code can rely on the breakdown being present whether or not a summary was written on that request. The field to read is the array `usage.iterations`.